**Claude Desktop says my MCP server "Needs a browser sign-in" on my SSH host. Do I really have to run a browser on that server?**

You don't. When the server's status line in a Claude Desktop SSH session reads `Needs a browser sign-in on <host>.`, the work is split between two machines. A terminal on the remote machine gives you the server's sign-in link, and you open that link in a browser on your own computer.

The status line appears in the **MCP servers** dialog, which you open by entering `/mcp` in the prompt box and selecting the server. For a server that runs `mcp-remote` without an `env` block on a Linux host, running the server's command in the remote terminal prints the link.